**Worked example: building the join payload for Zoom Client View**

In Client View, the full-page mode of the Zoom Meeting SDK for Web, a user enters a meeting through `ZoomMtg.join()`. The example in the Zoom plugin's Client View skill builds the argument as an object named `joinPayload` before making the call. The code below runs inside the `success` callback of `ZoomMtg.init()`.

```javascript
const joinPayload = {
  signature: signature,
  meetingNumber: meetingNumber,
  userName: userName,
  passWord: passWord,
  success: (res) => {
    console.log('Joined meeting');
    ZoomMtg.getAttendeeslist({});
    ZoomMtg.getCurrentUser({
      success: (res) => console.log('Current user:', res.result.currentUser)
    });
  },
  error: (err) => console.error('Join failed:', err)
};

if (userEmail) joinPayload.userEmail = userEmail;
if (tk) joinPayload.tk = tk;
if (zak) joinPayload.zak = zak;

ZoomMtg.join(joinPayload);
```

The object starts with four values, `signature`, `meetingNumber`, `userName` and `passWord`, together with `success` and `error` callbacks. The password key has a capital W in the middle, which is how Client View spells it.

Three optional fields, `userEmail`, `tk` and `zak`, are left out of the object literal and attached afterwards by `if` statements. The skill marks this as important: optional fields belong in the payload only when they hold real values, since passing undefined for some of them can cause runtime join errors. If `zak` is undefined, for instance, the guard means the payload has no `zak` key at all.

The `success` callback holds the post-join operations. It calls `ZoomMtg.getAttendeeslist({})` with an empty object and then `ZoomMtg.getCurrentUser()`, whose own success callback reads the current user from `res.result.currentUser`.